**How far does `read:analytics` reach?**

*Terse version: Enterprise Admin API key, only scope is `read:analytics`. What can it call, and what can't it?*

An Enterprise Admin API key with that scope is what Anthropic calls an Analytics API key, and it works with two APIs. One is the Claude Enterprise Analytics API, for engagement and adoption data. The other is the Usage and Cost Analytics API, for token usage and cost data, so the same key covers both kinds of reporting. The scope does not extend to Admin API endpoints such as those for members and invites. To call those, an Enterprise Admin API key needs other scopes in addition to or in place of `read:analytics`.